A support operations analyst asked Claude in Slack to compile last month's escalations. Ten minutes in, she remembers that one category should be excluded. Out of habit she starts a new message in the channel and types the mention again, unsure whether Claude would notice her otherwise.

In Claude Tag, the way to steer work that is under way is to reply in the same Slack thread. Once Claude is working in that thread, she doesn't need to @-mention it again, so a plain reply is enough:

```text
Leave out the billing category, please.
```

Her reply goes to the session that is running the task, the one holding the full context of her request. Had she asked in a new thread, Claude would have started a second session with no knowledge of the first.